**Checking whether an OpenTelemetry destination receives deliveries in Terraform**

A workspace's spans go to every enabled OpenTelemetry destination that covers it, so it matters whether a given destination is enabled. In the public-beta Anthropic Terraform provider, a destination (an OTLP/HTTP endpoint for exported spans) is an `anthropic_beta_telemetry_destination` resource. The answer appears in a pair of nested attributes, `enabled` and `disabled`, under an attribute named `state`:

```
state.enabled
state.disabled
```

Both nested attributes are read-only, as is `state` itself, and Terraform never alters it. Running `terraform apply -replace` produces an enabled destination, but it deletes the old one first, so export stops if the API refuses the new one.